The testing apparatus of Model Context Protocol (MCP) Inspector V2 is a set of shared test harnesses, fixtures and integration tests. It reaches across all Inspector surfaces: Inspector Core (the shared-code architecture), the Web UI, the CLI and the TUI (terminal UI). The Inspector V2 Working Group charter adopted on 2026-04-11 listed this work item with the status Planning and the WG Leads as its owners.